**Spotify's chief architect must have trained as a computer scientist, right?**

No. Niklas Gustavsson, Chief Architect and VP of Engineering at Spotify, is a molecular biologist by training. He told Boris Cherny in an Office Hours interview that during his PhD studies his field began producing what was then considered big data, much of it from genome sequencing, and he felt he needed to get better at programming. He switched over for what was intended as a sabbatical year, and by the time of the interview it had become close to 30 years in the industry. Gustavsson worked primarily on backend distributed systems for several companies near where he lives, then joined Spotify in 2011.